**`/commit-push-pr` when the remote isn't called origin**

*My push remote has a custom name. I assumed Claude Code's `/commit-push-pr` only lets `git push` through automatically for `origin`. Do I need to rename my remote?*

There's no need on a recent version. Claude Code 2.1.206 (July 9, 2026) widened what `/commit-push-pr` auto-allows: besides `origin`, it permits `git push` to the repository's configured push remote. That means the remote named in `remote.pushDefault`, or the sole remote when the repo has only one configured. If your custom-named remote is the only one, it already qualifies. In a repo with several remotes, set `remote.pushDefault` to the one you push to so that it's covered.